**Worked Example: Applying the Rigor Checks to a Tiered Lesson**

Suppose a reviewer has a hypothetical math lesson adapted into below-level, at-level and above-level versions, the kind of output that the `k12-lesson-differentiation` skill in Anthropic's k12-teacher-skills repository produces. The reviewer reads it against the Rigor (R) bucket of the repository's evaluation rubrics. R criteria test whether grade-level cognitive demand is maintained and are built to catch any downward drift in students' intellectual work. The bucket names three specific checks.

*Check 1: grade-level access for all students.* The below-level worksheet in this example drops the standard's hardest cases and keeps only the easy ones. That fails. No material may simplify below the standard's cognitive demand without a scaffold that preserves the core challenge, and the rule holds across tiers. A passing below-level version would include the full standard, hardest cases included, with scaffolding added. In the wording of the evals README, "Access supports are additive, not reductive."

*Check 2: critical thinking demanded.* Most items in the example ask only for a correct answer, but one shows a worked solution and asks students to judge whether the strategy is sound. That item meets the requirement, which calls for at least one task or prompt in which students explain reasoning, evaluate a strategy or connect representations.

*Check 3: student agency.* Every page of the student materials is guided or structured practice. That fails, because student-facing materials must contain at least one open-ended or reflective prompt.

The result is one check met and two missed. Criteria in these rubrics score independently, so the reviewer records each outcome separately and can point to two concrete repairs: restore the hardest cases with scaffolds, and add an open-ended or reflective prompt.